Every morning a litigation support clerk at a regional firm logs in to check whether anything new was filed in the team's open cases, then works out by hand what might now be due. She would like that check to run regularly without her starting it each time.

The Litigation Legal plugin in the Claude marketplace includes docket-watcher, a scheduled agent that watches court dockets, the courts' records of filings in each case. Its scope is the matters in the active portfolio. It pulls new filings, computes candidate deadlines, and cross-references against each matter's history and deliverables. The plugin's listing calls the computed dates "candidate deadlines" rather than final ones. For the clerk, a newly filed motion in an active matter would be pulled in and compared with that matter's past events and work product.